A warehouse inventory service has Claude's code execution tool produce a nightly stock report. The developer holds the resulting file's ID and needs the report saved on the server for a later job to pick up. The Claude Files API handles this in two steps with the Anthropic Python SDK: `client.files.download(file_id)` fetches the content, and `write_to_file` on the returned object saves it under the name you give.

```python
import anthropic

client = anthropic.Anthropic()

file_content = client.files.download("file_011CNha8iCJcU1wXNR6q4V8w")
file_content.write_to_file("output.txt")
```

The report qualifies because the code execution tool created it. Downloads are limited to files made by that tool or by skills, and user-uploaded files are excluded. Run this on SDK 0.124.0 or later, with no beta header. The Files API cannot be used on Amazon Bedrock or Google Vertex AI.